When a job gets done successfully within a turn or a few, needs little follow-up, and takes about as long as a job of that size should, Claude is working at a suitable level of thoroughness. In Claude Chat and Cowork, that outcome indicates that the effort setting is a good match for the task.